An Admin API key will not work for listing the workspaces that a service account belongs to in the Claude API. The credential that does work is an OAuth access token scoped to `org:admin`, which comes either from a workload identity federation rule or from running `ant auth login --scope org:admin`. This requirement applies to the beta endpoint called List Workspaces For Service Account, reached at `GET /v1/organizations/service_accounts/{service_account_id}/workspaces`, where the token is sent as the bearer value of the `Authorization` header.